**Having set up a few of these plugins, I expect the preventive maintenance step in Claude for Manufacturing's breakdown diagnosis gets skipped when there's no CMMS to read the schedule from. Correct?**

Not correct. The PM (preventive maintenance) adjustment step, which drafts an interval change meant to stop a failure recurring, stays in the breakdown-diagnosis skill whether or not a CMMS (maintenance management system) connector is live. What changes is its form. Without a connector the skill has no access to the current PM plan, so the step degrades to a recommendation that first asks what the current interval is. The proposal remains a draft for the planner, who owns that schedule.